**`plugin_notification` (Claude Code `Notification` hook matcher)**

The `plugin_notification` matcher makes a Claude Code `Notification` hook run when a mod raises a notification by calling `$.ui.notify`. The hook's `title` is the mod's name, unless the mod set a title itself. A hook is a user-defined shell command, and the matcher restricts it to this notification type.

```json
{
  "hooks": {
    "Notification": [
      {
        "matcher": "plugin_notification",
        "hooks": [
          { "type": "command", "command": "notify-send 'Claude Code' 'Claude Code needs your attention'" }
        ]
      }
    ]
  }
}
```